Pressed for time, a developer adapting a legal team's review workflow asks whether the step that makes copied contract text harmless in spreadsheet cells can be skipped. The Excel Output Spec of the tabular-review skill, in Anthropic's corporate-legal plugin (repository anthropics/claude-for-legal), rules that out. About its formula injection defense it says, "This is not optional."

The spec explains why: a spreadsheet that the user opens in Excel and that triggers a macro or exfiltrates data via DDE is a supply-chain attack on that user. Text from a counterparty is attacker-controlled, and a cell starting with a character such as `=` will be interpreted as a formula. The required step is to prefix text from documents, tool results and user pastes with a single quote before writing it in Excel, Sheets or CSV output.